**Does anyone get reminded of the migration deadline after a Claude Enterprise domain claim, or is that all on me as admin?**

Affected members are reminded. When you claim your domain, bringing accounts on your company's email domain into your Claude Enterprise organization, people with personal Claude accounts on it receive a reminder with their deadline in two places: by email and in the product. The deadline is the end of the 30-day migration window that opens when you initiate the claim. You should still forewarn those members yourself before initiating, and your notice can tell them to watch for that reminder.